Four different jobs lead to four different official Anthropic tools for the Claude API. Typing commands at a terminal or writing shell scripts points to the `ant` command-line tool. Calling the Messages API from application code points to a client SDK. Keeping workspaces and agents described as code is the role of the `anthropics/anthropic` Terraform provider. Reaching Claude from within some other framework's own API, such as the OpenAI SDK surface, is handled by the category called libraries and integrations.